# Briefing: Older Names in Zoom Virtual Agent Sample Code

**Subject.** The Zoom plugin, a partner-built plugin in the GitHub repository anthropics/knowledge-work-plugins, equips Claude to plan, build and debug Zoom integrations. Its virtual-agent skill carries an "Architecture and Lifecycle" reference for Zoom Virtual Agent integrations, which closes with notes on version drift, meaning a gap between current naming and the naming left in older material.

**The warning.** According to the skill, Zoom's documentation now uses "Virtual Agent" naming, while the official sample repositories still contain older names: `virtual-assistant` and `liveSDK`. The skill cautions that these older names can mislead search and code mapping. A developer who finds `liveSDK` or `virtual-assistant` in an official sample is looking at the older vocabulary, and the documentation uses "Virtual Agent" instead.

**A fixed order to map against.** When reading a sample, the opening steps of the skill's lifecycle give a sequence to compare the code with:

1. The bot flow and the campaign/entry configuration are provisioned.
2. The SDK snippet is embedded, and its runtime config is supplied: `apikey`, `env` and user context.
3. The host app, which is the web or mobile application holding the integration, waits until the Zoom Campaign SDK is ready and then registers its event callbacks.
4. The engagement is started or shown with `open` or `show`.

**Point to check.** Steps three and four carry an ordering. Readiness precedes callback registration, and callback registration precedes starting or showing the engagement. The lifecycle continues past these four steps to event handling, mobile bridge events and the end of the session.